A legal operations manager notices that finished diligence work keeps getting copied by hand. Someone pastes the list of documents into a spreadsheet, reformats the summary in a word processor, and then files everything under the matter.

Two connectors in Claude Cowork handle where data room diligence outputs end up. The iManage connector writes the document index, the issues list, and the diligence summary back to the matter workspace. The Microsoft 365 connector delivers the document index as Excel and the diligence summary as Word, ready for the deal team. A connector is the link that lets Claude work directly with a system, and one has to be added for each tool, so the manager's team connects iManage and Microsoft 365 separately. Permissions and access stay under the user's control.